**`client.beta.files`: upload, list, delete**

`client.beta.files` is the beta files resource of the Anthropic Python SDK. `upload(**params)` sends POST /v1/files and returns a `BetaFileMetadata`. `list(**params)` sends GET /v1/files and returns `SyncPageCursor[BetaFileMetadata]`. `delete(file_id)` sends DELETE /v1/files/{file_id} and returns a `BetaDeletedFile`. Of the three, `delete` is the one whose signature names a `file_id`. In the code, `client` is an SDK client and `params` is a dictionary of keyword arguments.

```python
metadata = client.beta.files.upload(**params)
files = client.beta.files.list(**params)
deleted = client.beta.files.delete(file_id)
```